**Wording a request so the answer is a graph**

Someone who wants to see the slack in an ordered plan, such as the weeks of a course, is best served by a graph, since a graph exposes which parts can shift. Getting one is a matter of asking for structure. With Claude, the question that does this is "which topics depend on which," which prompts it to draw the dependencies visually in the chat.